Codename goose, the open source AI agent that Block deploys internally with Claude in Databricks as its default model, spread quickly among Block employees. In Anthropic's case study, Block reported that goose adoption doubled in just one month. It also reported that user engagement was increasing 40-50% weekly as employees discovered new use cases for the agent.